The reference custom tool loop, the restartable async Python client for Claude Managed Agents, places one demand on the custom tools that it drives: each must be safe to repeat. When the process dies while a tool is running, the restarted loop executes that tool again. The repeated work goes through `call_tool`, the async function that the developer writes to run a tool by name with its input.

```python
text = await call_tool(call.name, call.input)
```